**Order of steps for EFS with Claude Opus 5.6 on Amazon Bedrock**

*I was about to create the S3 bucket for Enterprise Frontier Safeguards, and a colleague told me to hold off because we're on Claude Opus 5.6. Why would the model matter?*

Your colleague has a point. Ahead of setting up Enterprise Frontier Safeguards (EFS, in beta on Amazon Bedrock) for Claude Opus 5.6, find out how data retention works for that model on Bedrock. The answer decides whether the bucket is needed: should AWS confirm that zero data retention is on for Claude Opus 5.6, that model requires no Amazon S3 bucket. Without the confirmation, connect your own bucket, as EFS isn't live otherwise. A confirmation for Claude Opus 5.6 shouldn't be assumed to cover other models, so ask AWS about those.